**Where tests go in the Anthropic SDK for PHP**

A class under `src/Lib/<Area>/` that lacks a test file receives one under `tests/Lib/<Area>/`, with the same area name in both paths. A class that already has a test file should not be given another, and adding one is raised as "Important" in code review. These placement rules for the Anthropic SDK for PHP are written in `REVIEW.md` of the anthropics/anthropic-sdk-php repository.